**Which Claude API feature uses `mcp-tunnels-2026-06-22`**

The value `mcp-tunnels-2026-06-22`, sent in the `anthropic-beta` header, is what a client must supply to call the Claude API endpoints for MCP (Model Context Protocol) tunnels, such as `POST /v1/tunnels`. Code built on those endpoints carries a stability risk: changes can arrive with no deprecation period ahead of them. Both the header requirement and the risk apply to the Tunnels API, a research preview.